# Why a skill is blocked under a name the rule didn't spell out

In Claude Code, a skill can be blocked even though no permission rule contains its full name. A nested skill listed as `apps/web:deploy` is caught by a rule that gives just the unqualified name, the `deny` rule `Skill(deploy)`; versions earlier than v2.1.260 let the nested skill through in that situation. Similarly, the bundled `/code-review` has the alias `/review`, so the rule that stops it can be written with the alias alone, as the `deny` rule `Skill(review)`.